`skipDangerousModePermissionPrompt` is a Claude Code permission setting that skips the confirmation dialog shown before bypassPermissions mode. Its scope covers three of the four settings files: user settings in `~/.claude/settings.json`, local settings in `.claude/settings.local.json`, and the managed settings an organization deploys. The project file, `.claude/settings.json`, is not a valid place for this key.